**Q: I'd love for my Slack assistant to hold on to things from one session to the next. Does the Slack × Claude Managed Agents quickstart have a way to do that?**

It suggests a memory store, which provides cross-session persistence. First add a `memory_stores/<name>.yaml` file. Next apply it with the `ant` CLI, including `memory_stores` among the directories you name; this creates the store and records it in `claude-lock.json`. Finally, take the store's ID from `claude-lock.json` and pass it in a `resources` entry on `sessions.create`:

```
resources: [{type: "memory_store", ...}]
```

The exact fields behind the `...` are in the `/claude-api` skill's `shared/managed-agents-*.md` docs.